**Will a Message Batches item fail with "The block is bound to a different conversation"? My regular Claude API calls do.**

It won't get that 400 error if it leaves `thinking.block_binding.prefix_mismatch_behavior` unset. The error comes from the prefix check of preserved thinking, which rejects a thinking block when something before it (such as `system`, `tools`, or an earlier message) changed after Claude produced it. Models with preserved thinking include `claude-opus-5-6` and `claude-sonnet-5-6`.

In Anthropic's Message Batches API, an item with that setting unset never receives the 400 error, even when its history holds a block that fails the check. So a batch that finishes without this error doesn't prove that your code left the conversation unchanged.